**Briefing for organization admins: Claude Code 2.1.321**

Five changes in Claude Code 2.1.321 affect how organization settings take effect.

*Fable model migration.* Saved picks of Fable 5.1 move to `fable`. On Team and Enterprise plans this happens once the organization allows it, while Pro and Max plans move at once. A user can return with `/model claude-fable-5-1`.

*Plugin marketplaces.* A marketplace name declared in managed `extraKnownMarketplaces` can't be added from another source, and an entry from elsewhere is hidden. Plugins listed by the declared marketplace are reinstalled from it. When the declared marketplace takes over from an undeclared source, saved data is set aside for `cleanupPeriodDays`, while options and secrets stay set aside until someone runs `claude plugin restore-set-aside`.

*Claude apps gateway policies.* Under `policy_mode: layered`, managed MCP servers now accumulate across every policy that matches, and a policy with `match: {}` counts. A gateway that already uses layered mode will serve more once it is upgraded.

*Claude in Chrome.* When an app running Claude Code supplies the Claude in Chrome tools, as the Claude desktop app's Code tab does, those tools now obey the organization's Claude in Chrome policy.

*Mods written by Claude.* The managed settings `allowUnsandboxedCommands: false` and `allowManagedDomainsOnly` do not cause a prompt before these mods turn on. In auto and bypass modes they turn on without asking, and in `dontAsk` mode they don't load.